**Echoing `messages` and `tool_use.input` unchanged**

Storing and echoing wire bytes means persisting the Claude API `messages` array exactly as sent and assistant content exactly as received. Preserved-thinking models such as Claude Fable 5.2 need this, since `thinking` blocks are checked against earlier messages. Echo `tool_use.input` as the API produced it and leave text blocks untrimmed. A normalized copy may be used for execution. In this Python sketch, `normalize` and `run_tool` are your own functions:

```python
import copy

args = normalize(copy.deepcopy(tool_use.input))  # execution only
result = run_tool(args)
# tool_use.input goes back in messages unchanged
```